The `retry-after` value sets the minimum wait, in seconds, after the Compliance API's Delete project endpoint returns 429 for a project in the new projects experience (Claude Enterprise only). Wait at least that long, then repeat the call. If another 429 comes back, back off. This rule holds only when the response lacks an `x-should-retry: false` header, which would mean not repeating the call at all.